A database administrator at a payments company is asked how an agent might look up past transactions before judging a suspicious one. He would like sample records that are ready for search, so that he doesn't have to prepare them himself.

The notebook `CMA_with_mongodb_atlas.ipynb`, in the Claude Managed Agents part of Anthropic's claude-cookbooks repository, grounds a fraud-review agent in retrieval from MongoDB Atlas. Its approximate runtime is 4 minutes.

The data comes from the `mongodb_on_cma/` fixture in `managed_agents/example_data/`. That directory holds `seed_transactions.jsonl`, a file of 20 fraud-review transactions, one per line. The transactions come with precomputed 1024-dimension embeddings, the numeric vectors used for vector search, so those are already in the file when he opens it. The file is checked in to the repository.